**`model` and `fallbacks` on a token retry**

`model` and `fallbacks` both need attention when a Claude API client retries after an `available_on_other_model` refusal under Resumable Messages (beta). `model` is set to a model that a fallback credit retry allows, and `fallbacks` is left out of the request. Besides `resumption`, the retry may alter the same fields that a fallback credit retry may alter. Those fall into two groups, the "Can change" and "Can be removed, not added" rows of "Fields that must match".